"I don't know how to write requirements," says a school bus scheduler who is tired of phoning drivers about route changes. He has a real problem but only a vague picture of the fix.

Anthropic's AI-native SDLC playbook does not ask him for formal language. The first step toward intent.md, the Markdown proto-spec that starts development, is to describe the problem to Claude in his own words. He might say what he cannot do today, who is affected, what better looks like, or what is out of scope. For example: "I can't reach all drivers at once, and I don't want to change the routes themselves."

The second step is to brainstorm until the idea is concrete. Claude asks the questions an analyst would ask, covering scope, users, constraints, and what success looks like, and the scheduler answers from his daily experience.